**Folder layout for a multi-file skill?**

*I have some code, extra docs and a couple of templates for one Agent Skill. Where does each go?*

The agent skills open standard suggests three subdirectories inside the skill's directory:

- `scripts/` holds executable code.
- `references/` holds additional documentation.
- `assets/` holds images, templates or other data files.

Your code belongs in `scripts/`, the extra docs in `references/` and the templates in `assets/`. Keep the essential instructions in SKILL.md, the skill's main file, and link from it to these supporting files with clear directions about when to load them. Claude Code then reads the supporting material only when a request calls for it.